Five stories of at least 1000 words each, every one about a different animal, did not fit in one response in the May 8, 2024 Claude Cookbook notebook on sampling past max tokens, which is configured for the legacy model `claude-haiku-4-5` (Claude Haiku 4.5). The text stopped in the middle of a sentence during the fifth story. That cutoff is what happens when a prompt calls for more output than a single Claude API request permits, and the limit responsible was the request's `max_tokens=4096` setting.